# Citations and the problem of trust in document question answering

Trust is one of the biggest challenges in working with PDFs in Claude. A reader who receives a fluent answer about a document often has no direct evidence that the answer reflects what the document says, and must accept the interpretation on faith. Claude's citations feature, which can be enabled for PDFs sent through Amazon Bedrock, addresses this by exposing the exact origin of the information.

A citation here is structured data returned along with the answer, in what are called citations content parts. For each statement, these parts record where Claude found supporting evidence: which document it was, which page numbers were involved, and even the exact text that influenced the response.

Four benefits follow for applications built around PDFs.

1. **Verification.** A user can return to the original document and check Claude's work.
2. **Confidence.** People trust an AI response more when they know where its information comes from.
3. **Transparency.** The reasoning process becomes something that can be seen and audited.
4. **Accuracy.** Citations encourage more careful extraction of information from the document.

The feature is especially valuable where accuracy and source attribution are critical, which is the case in professional, academic and research work. A student asking how Earth's oceans formed, using a PDF excerpt of an encyclopedia article, can follow the cited page number and read the supporting passage directly. With citations enabled, Claude acts as a transparent research assistant that shows its work, and the user no longer has to treat it as a black box.